**Q: I run a little shop and I've noticed my angriest customers hardly ever write the word "disappointed" when they email me. They just vent. Does Anthropic's Small Business plugin account for that when it looks through Gmail for complaints?**

It does, and your observation matches its guidance. The gotchas file (a list of mistakes for Claude to avoid) of the plugin's review-reputation skill has an entry titled "Gmail keyword list too narrow." It warns that customers don't use standard complaint keywords. A 1-star experience, it says, often surfaces as "took forever" or "never again" rather than "disappointed." A Gmail search built only on formal complaint vocabulary would pass over those messages, so the skill points Claude to a fuller keyword list that includes those everyday phrasings.